Rebuilding the fragment-by-fragment appearance of an agent's reply after the fact is not possible from stored Claude Managed Agents (beta) history. The session list at `GET /v1/sessions/{id}/events` and each thread's history hold the buffered events, such as the complete `agent.message`, without the partial text that came before. Those partial pieces and their announcements are the live-preview events `event_delta` and `event_start`, which exist on the live SSE stream alone and are never persisted.